The Porkbun MCP server, offered as a plugin in the Claude marketplace, can be tried with a sandbox key. Users mint this key themselves, and it is free and isolated. With it they can rehearse the full domain lifecycle without spending money and without touching a real registry, according to the plugin's listing.